A Claude Code plugin marketplace (a catalog of plugins defined in `.claude-plugin/marketplace.json`) sometimes validates cleanly and then fails at the add step or the install step. A wrong `repo` in a `github` plugin source is one example, because it appears only at install. The gap comes from the scope of the check: nothing outside the marketplace directory is read by `claude plugin validate`. Installing from the marketplace on your own machine covers problems that validation leaves unreported.